**Read-only attributes of `anthropic_beta_agent`**

The `anthropic_beta_agent` resource of the Anthropic Terraform provider exposes five read-only attributes for a Claude Managed Agents agent:

- `id` is the ID of the resource.
- `created_at` is a timestamp in RFC 3339 format.
- `updated_at` is also an RFC 3339 timestamp.
- `archived_at` records when the agent was archived and is null if it is not archived.
- `version` is the agent's current version number, which starts at 1 and increments when the agent is modified.